Guests at a hotel lobby kiosk should read Claude's words about checkout times, yet the C# prototype receives a mix of incoming events and the developer can't tell which ones carry readable text.

The kiosk streams from the Claude C# SDK's tool runner (beta), which executes tools for Claude and yields one stream of events per API call through `runner.Streaming()`. Text is extracted with two checks. `TryPickContentBlockDelta` succeeds when the event is a content block delta, an incremental piece of content. `Delta.TryPickText` succeeds when that piece is text. The characters are then in `textDelta.Text`, and events failing either check are skipped.

```csharp
// runner comes from client.Beta.Messages.ToolRunner(...) with Model.ClaudeOpus5_6
await foreach (var stream in runner.Streaming())
{
    await foreach (var streamEvent in stream)
    {
        if (
            streamEvent.TryPickContentBlockDelta(out var deltaEvent)
            && deltaEvent.Delta.TryPickText(out var textDelta)
        )
        {
            Console.Write(textDelta.Text);
        }
    }
    Console.WriteLine();
}
```